Claude Tag direct messages with Claude were extended in the Claude Code 2.1.285 release of September 29, 2026. The release added them for members on an Enterprise plan who hold a Standard or Usage-Based Chat seat and also have Cowork. From that release, a seat that includes Claude Code was no longer required for these direct messages.